Promptfoo, the evaluation tool used by the Text-to-SQL with Claude cookbook in Anthropic's claude-cookbooks repository, runs `python` in the shell by default. The cookbook's evaluation README therefore says to make sure that `python` points to the appropriate executable. When no python binary is present, the following error appears:

```
python: command not found
```